Success is one of four outcomes that a request in a Claude API message batch can report; the others are an error, a cancellation and an expiry. PHP code written against the Claude PHP SDK sees them as the strings `'succeeded'`, `'errored'`, `'canceled'` and `'expired'`. To list the requests that did not succeed, compare against the property that carries these strings, `$entry->result->type`.

```php
$notSucceeded = [];
foreach ($client->messages->batches->resultsStream($batch->id) as $entry) {
    if ($entry->result->type !== 'succeeded') {
        $notSucceeded[$entry->customID] = $entry->result->type;
    }
}
```